Checkpoint signatures and consistency proofs work as a pair in the Access Transparency transparency log (beta, Anthropic's Compliance API). A checkpoint is a signed statement committing to the log's entries. If its signature comes from a key listed in Anthropic's published key fingerprints, the checkpoint came from Anthropic's log. A consistency proof from the checkpoint you saved last time then shows that the newer one is an append-only extension, with nothing removed or changed. The protection against a rewritten history comes from the checkpoints you keep.